A deputy general counsel wants her team to settle everyday matters themselves but to know exactly when to pass one upward.

The privacy-legal plugin in Anthropic's claude-for-legal GitHub repository sets such conditions in the escalation table of its practice profile template. Three issue types escalate only when a named condition is met, and "you" in the table means the plugin's user.

- A routine DSAR (data subject access request) stays with the handler and escalates to the user on unusual scope, a litigation hold or a potential dispute.
- A customer DPA (data processing agreement) negotiation stays with the user and escalates to the general counsel (GC) when terms fall outside the fallbacks in the DPA playbook.
- A PIA (privacy impact assessment) for high-risk processing is handled by the user, possibly with a review committee, and escalates to the GC or data protection officer for biometric data, children or automated decisions.